When a quarterly number in the earnings preview is raw data rather than a calculation, its appendix row records both the provider, S&P Capital IQ, and the exact call behind it. The call names the ticker, the line item, the period type and the period. Diluted EPS, for example, is cited as:

```
get_financial_line_item_from_identifiers(identifier='[TICKER]', line_item='diluted_eps', period_type='quarterly', period='[Q# FY####]')
```

Revenue and gross profit rows substitute `revenue` and `gross_profit`. This citation style comes from the report template of the S&P Global plugin's earnings-preview-beta skill.